**Q: To save effort, I'd like one broad authorization server rule covering all our agents, with scopes managed inside self-hosted Claude Managed Agents. Any downside with workload authorization grants?**

Yes. With workload authorization grants (beta), the real limits on an agent's access live at the authorization server. By default, any caller with a role on your self-hosted Claude Managed Agents server can create agents and vaults, and that lets the caller choose the scope. A rule that is wider than one agent admits other agents, so your broad rule would admit more than the agent you had in mind.

Consider session access as well. Whoever can start an agent's sessions, or send messages to them, uses that agent's access.